**I maintain an MCP SDK and think we've outgrown our tier. Can I just declare the higher one in our README?**

No. You assess your SDK and apply, and the MCP maintainers assign the tier. SEP-1730, the Model Context Protocol (MCP) proposal created on 2025-10-29, lays out five steps for tier advancement:

1. **Self-assessment:** you evaluate your SDK against the tier criteria.
2. **Application:** you submit a tier advancement request with evidence.
3. **Review:** the community reviews it for two weeks.
4. **Validation:** automated conformance testing and GitHub statistics on issues are checked.
5. **Decision:** the MCP maintainers assign the tier.

Your issue-handling record on GitHub is part of the validation step, alongside the test results.